**Does cutting down on schemas help, or only waiting?**

For structured outputs on the Claude API, the remedy depends on why the JSON output schema didn't compile. If the API simply can't compile it at the moment, the response can be a 529, and the advice is to try again later. If your organization has exhausted its share of compilation time, you can either wait or reduce the number of different schemas you send. That second situation is a 429 whose error code is `schema_compilation_rate_limit_exceeded`.